**Three suspicious paths and what gives each away**

Consider three values that could arrive in a file request from Claude. `/notes/todo.txt` lacks the `/memories` prefix. `/memories/../todo.txt` has the prefix yet contains `../`, and a variant written with `..\\` or a similar traversal pattern deserves the same rejection. `/memories/%2e%2e%2ftodo.txt` carries a URL-encoded traversal sequence. Catching each one takes a different test on the path string: a prefix check, a traversal pattern check and a watch for encoded sequences. Together these are safeguards against directory traversal for a handler of Claude's memory tool, which runs client-side in your application.